**My existing MCP server sends log notifications. Do I have to announce that somewhere, or can I just send them?**

You have to announce it. A Model Context Protocol (MCP) server that emits log message notifications MUST declare the `logging` capability, whose value is an empty object:

```json
{
  "capabilities": {
    "logging": {}
  }
}
```

Declaring the capability does not let the server log whenever it likes. In protocol version `2026-07-28`, it may send `notifications/message` only for requests that carry `io.modelcontextprotocol/logLevel` in their `_meta`. Logging is also deprecated as of that version, so an existing server like yours SHOULD migrate to `stderr` for stdio transports or to OpenTelemetry for structured observability.